A developer on a hotel booking site is adding an agent that refactors the site's Go services. She wants its actions to be able to stop and wait for a human's go-ahead, and she was about to write her own wrapper for that.

Claude Managed Agents (beta) covers this with the `auto` permission policy, under which a tool call can pause for approval. It is set as a default on the agent toolset, the group of tools attached to the agent. In the Go SDK, the setting goes in the `DefaultConfig` field of `anthropic.BetaManagedAgentsAgentToolset20260401Params`:

```go
DefaultConfig: anthropic.BetaManagedAgentsAgentToolsetDefaultConfigParams{
    PermissionPolicy: anthropic.BetaManagedAgentsAgentToolsetDefaultConfigParamsPermissionPolicyUnion{
        OfAuto: &anthropic.BetaManagedAgentsAutoPolicyParam{},
    },
},
```

An empty `BetaManagedAgentsAutoPolicyParam` struct assigned to `OfAuto` selects the policy. Her project must use Go SDK 1.72.0 or newer, since that is the minimum version for `auto`.